A Claude Enterprise member who was set to "Custom" can be moved back to a mapped role after a full directory sync, and custom roles then stop applying to them. This happens when the "Custom" setting predates the enabling of group mappings and the member isn't in an identity provider (IdP) group mapped to "Custom." Placing them in such a group prevents the reversion. The cause is SCIM directory sync, which owns every member's role once group mappings are enabled.